The maintainer of a weather-station network prefers plain HTTP calls and wants its fault-reporting agent to read tickets from an MCP server without a stored secret. A vault already exists.

Workload authorization grants in Claude Managed Agents, a request-only beta on the Claude API, let the agent call the server as itself. The credential is created with `POST /v1/vaults/{vault_id}/credentials`, sending a `display_name` and an `auth` object of type `wag`:

```bash
curl --fail-with-body -sS \
  https://api.anthropic.com/v1/vaults/vlt_011CZkZDLs7fYzm1hXNPeRjv/credentials \
  -H "Authorization: Bearer $(ant auth print-credentials --access-token)" \
  -H "anthropic-version: 2026-10-21" \
  -H "anthropic-beta: managed-agents-2026-04-01" \
  -H "content-type: application/json" \
  -d '{
    "display_name": "Tickets",
    "auth": {
      "type": "wag",
      "mcp_server_url": "https://mcp.example.com/mcp",
      "scope": "tickets:read"
    }
  }'
```

The vault ID, server URL, and scope are placeholders to replace, and `scope` can be removed if none is needed. Here the bearer token comes from CLI sign-in. Workload Identity Federation or a Developer API key also works in that header; Admin API keys aren't supported.